**Java dev here. I tried `runner.addTools()` after seeing it in a TypeScript snippet. What's the right name, and is anything else required?**

Java uses the singular: `addTool()` and `removeTool()`. The helpers that add or remove tools during a tool runner loop are spelled differently across the Anthropic SDKs:

| SDK | Add | Remove |
|---|---|---|
| Default form, as in Python | `add_tools()` | `remove_tools()` |
| TypeScript, PHP | `addTools()` | `removeTools()` |
| Java | `addTool()` | `removeTool()` |
| C#, Go | `AddTools()` | `RemoveTools()` |

The right name isn't enough by itself. The tool runner is in beta, and both helpers have three conditions. The model must support mid-conversation system messages and tool changes. The runner must be created with the `inline-tools-2026-09-15` beta. The platform that you call must accept that beta.